**Q: I've edited `dispatcher.retentionDays` in all three of our environments' values files. Will one upgrade of the server chart roll that out? This is post-rollback cleanup for self-hosted Claude Managed Agents on Kubernetes.**

That setting lives in the sandbox values files, so you apply it with the sandbox chart, once per environment. From the archive of the release that is running, run this command three times, each with that environment's own Helm release name, namespace, and sandbox values file:

```bash
helm upgrade cma kubernetes/chart --namespace cma -f cma-values.yaml --wait
```

Copy the session files that you want before the first run. Applying the limit turns idle cleanup back on, and sessions already past it can lose their `/workspace` files within minutes. Hold off while you run 0.17.x or earlier, or until your usual idle limit has passed since a restore.